Custom roles are a feature for organizations on the Claude Enterprise plan, and they are managed at Organization settings > Roles. A custom role is a set of permissions that decides which features members can use. Owners and Primary Owners can manage custom roles, and so can members whose own custom role has the Identity & Access permission set to "Can manage."